**Interface brief: a status panel for Claude message batches**

The operations team wants a small panel for jobs that run on the Message Batches API, which handles Claude Messages API requests asynchronously. The backend is TypeScript with `@anthropic-ai/sdk`; `client` is an `Anthropic` instance and `messageBatch` is the object returned when the batch was created.

**Two levels, two areas.** The header shows `processing_status`, which describes the batch as a whole. Values that the panel handles include `"ended"` for a completed batch and `"canceling"` after a cancel call. The detail table shows `result.result.type`, which describes the fate of one request. The two are never merged into a single badge, because an ended batch can contain requests that did not succeed.

**Refreshing.** The backend fetches the batch, stops once it has ended, and otherwise sleeps for 60 seconds:

```typescript
let batch;
while (true) {
  batch = await client.messages.batches.retrieve(messageBatch.id);
  if (batch.processing_status === "ended") break;
  console.log(`processing: ${batch.request_counts.processing}`);
  await new Promise((resolve) => setTimeout(resolve, 60_000));
}
```

**Numbers.** All counters come from `request_counts` on the retrieved batch. While the loop runs, the panel displays `request_counts.processing`. After the loop exits, it switches to `request_counts.succeeded` and `request_counts.errored`.

**Stop button.** A click passes the batch's `id` to the cancel method and puts the returned status in the header:

```typescript
const cancelled = await client.messages.batches.cancel(messageBatch.id);
console.log(`Status: ${cancelled.processing_status}`); // "canceling"
```

The detail table has a row style for results whose type is `"canceled"`, so that stopped requests stay visible next to the succeeded, errored and expired ones.